**`SwitchToVideoWall()` and `SwitchToActiveSpeaker()`**

`SwitchToVideoWall()` is the `IMeetingUIController` method that switches to gallery view in the Zoom Meeting SDK for Windows. To record gallery view instead of active speaker, an app calls it before starting the recording. The controller comes from `GetUIController()` on the meeting service, and it also offers `SwitchToActiveSpeaker()` for active speaker view. This function is from the local-recording guide of the partner-built Zoom plugin in Anthropic's knowledge-work-plugins repository.

```cpp
void switchToGalleryView() {
    IMeetingUIController* uiController = g_meetingService->GetUIController();
    if (uiController) {
        SDKError err = uiController->SwitchToVideoWall();
        if (err != SDKERR_SUCCESS) {
            std::cerr << "Failed to switch to gallery view" << std::endl;
        }
    }
}
```